**"Run in background" in the Claude Code VS Code extension**

"Run in background" is an option added to the VS Code extension in Claude Code 2.1.287. It moves a running command or sub-agent to the background so that you can keep working. That release also changed the Claude in Chrome "Enabled by default" switch, which now connects the editor's own sessions too; those sessions still ask before browser actions.